Sometimes the last eval run of a cost-cutting effort on a Claude app misses its gates. Two responses are possible, and only one is correct. The wrong one is to take that run's results and begin hunting for a new prompt, model or effort level from them. The right one is to state plainly which configuration was the best to hold its gates, and report that. The run in question is the joint confirm, and this handling is part of the overall stopping rule of an eval-driven cost-reduction search.